Porting a quick, no-reasoning task from direct Claude API calls into an agent changes which control is available. The original code calls `/v1/messages` and sets `thinking.type` to an off value that its model accepts, something only select models allow. That option belongs to the Messages API alone. In Managed Agents, Claude's thinking stays on at all times, so the developer adjusts effort there.